In the `quote-build` skill of Anthropic's Claude for Manufacturing plugin, a customer counter is not a new quote. A counter is the customer coming back on an existing quote with a request, such as "can you do better at 1,000?", "we need it two weeks earlier" or "drop the anodize". The skill instructs Claude to revise the existing quote in place and to preserve a change record of the revision.